When tools live on two different remote servers, say one for Jira and one for Notion, a developer does not have to split the work across separate API calls to make both available to Claude. Several Model Context Protocol (MCP) servers can be connected within the same Messages API request. The capability comes from the MCP connector, a Claude Platform feature in beta.